Five drafting features of a company's written consents are captured when Anthropic's corporate-legal plugin (claude-for-legal repository) is set up: the exact resolution phrasing, the depth and style of WHEREAS / NOW, THEREFORE recitals, the closing officer-delegation authorisation, any counterparts and electronic signature wording that is present, and the signature block. Claude reads them from a consents repository or from prior consents the user uploads. Following the cold-start-interview skill, it stores the results in the config's `## Board & Secretary` heading, under `**Consents repository:**` and `**Consent format:**`.